**Q: Critical versus High in a commercial-legal vendor review: where's the line?**

The line comes from the team's playbook. In the severity calibration of the `vendor-agreement-review` skill, part of Anthropic's commercial-legal plugin, 🔴 Critical means "Don't sign without fixing." It applies to a term on the team's "never accept" list in `~/.claude/plugins/config/claude-for-legal/commercial-legal/CLAUDE.md`, or to a deal-breaker. 🟠 High means "Strongly push; escalate if they won't move." It applies to a term outside the playbook's stated fallback range, meaning the positions below standard that the team has accepted before. A Critical term blocks signature until it is fixed, while a High term calls for pressure and then escalation.